A property-management company wants to run the same set of questions over a large archive of leases, with each answer pointing to the clause behind it. The engineer also wants to size requests in advance and reuse a long lease across several questions. He assumes that asking for clause references means giving up those tools and writing a separate pipeline.

No such trade is needed. Citations in the Claude API, enabled with `citations.enabled=true` on each `document` block, return the passages that support each claim. The feature is compatible with batch processing, token counting and prompt caching, among other API features. For caching, he adds `cache_control` to the top-level document block that holds the lease, so later requests with that lease benefit from the cached content.

One combination does fail. Structured outputs cannot be used with citations, and including `output_config.format` alongside citation-enabled documents produces a 400 error.